Every Friday, the lead of a board-game rules assistant copies costs into a spreadsheet to check that the staging workspace hasn't overspent. She would rather have requests stop automatically.

Claude Platform on AWS lets a user with the Claude Console Admin role set monthly spend limits below the usage tier's cap, in US dollars at list prices. She goes to `platform.claude.com/spending/spend-limits` and makes sure an email recipient is in place, since a limit needs at least one. For staging, she looks under **Workspace limits**, selects that workspace from the dropdown menu, and clicks **Set limit** (or **Adjust limit**) next to **Monthly spend limit**. A ceiling for the whole company uses the same buttons under **Organization limit**.

When usage reaches the limit, requests fail with HTTP 400. Spend can lag by about 2 hours, and any overshoot is billed.